**Hosting options for Claude in Microsoft Foundry**

Microsoft Foundry offers Claude models in two hosting options, named Hosted on Azure and Hosted on Anthropic. The customer chooses one of them when configuring the model deployment in Microsoft Foundry. The choice matters to organizations that use Foundry as the inference provider for Claude Desktop on third-party (3P) mode. Anthropic operates the Claude models under either option.